Aisha, a new sales coordinator, types `@Claude summarize this thread` in her team's Slack channel. No summary arrives. She gets a message saying her role doesn't allow Claude Tag, and she worries the whole channel saw it. A direct message to Claude ends the same way.

Her company is on the Claude Enterprise plan and has turned on **Restrict to roles with Claude Tag access**. Claude Tag is the Claude app in Slack, and with that toggle on, a member needs a role that grants the **Claude Tag in Slack** capability. When none of a member's roles grants it, Claude doesn't act on their @-mentions or DMs. The notice is private, so only Aisha can see it.

The notice also tells her the next step: ask her admin for access. The admin can place her in a group that holds a role granting the capability.